**Q: Claude used web search and my own weather tool. Why did only my tool cause a second request in the trace?**

The Claude API runs a server tool such as web search itself, so it sits inside one request's server span, between two model requests. Your custom tool runs in your application, so the request ends when the model asks for it. The Messages tool runner, the Anthropic SDK helper that executes your tools, then runs it and sends the result in a new request:

```text
anthropic.messages.tool_runner
  anthropic.messages.create (CLIENT)
    anthropic.messages.create (SERVER)
      anthropic.model_request
      anthropic.tool_use web_search
      anthropic.model_request
  anthropic.custom_tool_use get_weather
  anthropic.messages.create (CLIENT)
    anthropic.messages.create (SERVER)
      anthropic.model_request
```

In this OpenTelemetry trace, the model gives its final answer in the second request.